**I'm new to Countersignatory, the plugin that lets an agent buy a human's answer. What shapes of question can my agent send, and what comes back?**

Countersignatory offers three task templates, and each one fixes the form of the reply. The approval template returns approve or reject. The verification template returns one of `true`, `false` or `cannot_tell`, so the responder has a way to say the matter can't be determined. The judgment template returns one label chosen from up to 10. All three come back with a reason alongside the verdict or label. Every answer also says who gave it and how that person is disclosed, so the agent receives an attributed answer from a human. An agent unsure whether to send a refund, for example, would use the approval template.